# Timeline: 2026–2027 dates in the AI Governance Currency Watch

The AI Governance Currency Watch is a reference file in the `ai-governance-legal` plugin of Anthropic's claude-for-legal repository on GitHub. The selected dates below are as the file reported them when it was last verified on 2026-05-10, and the file says to verify each one before relying on it.

- **January 1, 2026.** Texas's TRAIGA came into force. The Texas Attorney General holds exclusive enforcement, penalties run $10K–$200K per violation, and there is a 60-day cure period.
- **March 2026.** *FTC v. Humor Rainbow/OkCupid* treated undisclosed training-data sharing as a §5 violation. The file cites the case as a sign that the FTC's §5 theory is expanding.
- **April 13, 2026.** Maine's LD 2082 was signed. It prohibits AI-delivered therapy without a licensed professional.
- **April 14, 2026.** Nebraska's LB 525, the Conversational AI Safety Act, was signed, covering disclosure to minors and a chatbot-is-not-human disclosure.
- **May 7, 2026.** The EU Digital Omnibus reached provisional agreement, with formal adoption by the Council and Parliament still pending.
- **June 30, 2026.** SB 25B-004 had postponed the effective date of the Colorado AI Act (SB 24-205) to this day.
- **December 2, 2026.** The Digital Omnibus set this new deadline by shortening the EU AI Act transparency grace period to 3 months.
- **January 2027.** A pending ADMT Framework rewrite would push Colorado's effective date to this month.
- **August 2, 2027.** The Digital Omnibus moved the EU AI Act national sandbox deadline to this date.

The file gives no date for Tennessee's SB 837, which provides that "person" in the Tennessee Code does not include AI.